Lena runs operations for a design agency, and her automation removes items from agent sessions overnight. Its log says only "request sent". She wants each line to record what was actually deleted.

The Claude API already gives her that information. The beta Delete Session Resource endpoint for Managed Agents, `DELETE /v1/sessions/{session_id}/resources/{resource_id}`, returns a `BetaManagedAgentsDeleteSessionResource` object, which is the confirmation of the deletion. It has three fields:

- `type`, with the value `"session_resource_deleted"`
- `session_resource_id`, the ID of the deleted session resource
- `id`, which is deprecated and always has the same value as `session_resource_id`

Lena changes her automation to parse the response body and to log `type` and `session_resource_id` for each call. She skips `id`, because it is deprecated and repeats a value she already records.